**Q: So here's my situation: the command-line tool I want my Claude Managed Agents agent to use reads its credentials from an environment variable. Is there any supported way to give the agent that kind of credential?**

There is. Vaults can hold environment variable credentials, so agents can use CLIs, SDKs, and other services that authenticate through environment variables. A command-line tool like yours falls into that group: the credential it expects is the kind a vault can hold. Anthropic added this on June 9, 2026, in the same release that introduced scheduled deployments, the public beta feature that starts a new Claude Managed Agents session on a cron schedule.